**How do I turn on the beta in the Python SDK when compacting old turns and keeping new ones, and which calls need it?**

Pass `betas=["compact-2026-09-04"]` to `client.beta.messages.create`. Keep-tail compaction, the Claude API beta pattern that summarizes older turns and resends recent ones verbatim, takes two requests, and both carry that header: the compaction request with the older turns, and the request that continues the conversation after the returned block.

```python
summary = client.beta.messages.create(
    model="claude-opus-5-6",
    max_tokens=16000,
    betas=["compact-2026-09-04"],
    messages=older,
    compaction={"type": "summarize"},
)

response = client.beta.messages.create(
    model="claude-opus-5-6",
    max_tokens=8192,
    betas=["compact-2026-09-04"],
    messages=history,
)
```

Here `older` holds the messages before your cut, and `history` holds the block, the kept turns and the new `user` message.